# Five Misconceptions About SPIFFE Authentication to the Claude API

Workload Identity Federation (WIF) lets workloads with SPIFFE identities authenticate to the Claude API. These beliefs about it are wrong.

**"It only works with SPIRE."** SPIRE is the open-source reference implementation of SPIFFE, the CNCF standard for workload identity, and several commercial products issue SPIFFE-conformant identities too. Anthropic federates with any implementation whose JWT-SVIDs (SPIFFE identities in signed JSON Web Token form) are OIDC-compatible.

**"Any SVID will do."** WIF accepts JWT-SVIDs and nothing else from SPIFFE. An X.509-SVID cannot be used.

**"Installing SPIRE gives me a discovery endpoint."** The SPIRE OIDC Discovery Provider is absent from a default install and has to be deployed separately, alongside SPIRE Server. It serves `/.well-known/openid-configuration` and a JSON Web Key Set endpoint for the trust domain's JWT signing keys, so that JWT-SVIDs can be validated as standard OIDC tokens. Federation in `discovery` mode depends on that provider running and being publicly reachable.

**"I can choose my own audience string."** The audience requested when fetching a JWT-SVID for the Claude API is always `https://api.anthropic.com`. The federation rule at Anthropic carries the identical value in its `audience` matcher.

**"A Kubernetes cluster needs SPIRE to federate, and SPIRE needs Kubernetes."** Both halves are false. A cluster that runs SPIRE suits WIF with SPIFFE. A cluster without SPIRE can use WIF with Kubernetes, which authenticates with the cluster's native projected service-account tokens. In the other direction, SPIRE-based federation applies anywhere SPIRE Agent runs, which includes virtual machines and bare-metal hosts as well as pods.